**Request hook installation in Kubernetes**

The request hook of Claude Code's self-hosted Agent Proxy, an executable named `request` that can block or answer requests, is installed in Kubernetes through the pod spec, the image, and a ConfigMap. Add `SELF_HOSTED_AGENT_PROXY_HOOKS_DIR` to the pod spec's `env`, and create the folder it names in the image. Then mount the hook into that folder from a ConfigMap marked `immutable: true`, as the one file `request`, using `subPath: request` and `defaultMode: 0755`.